**Q: Does the back end in a Linked billing integration sign in to the Claude API as one of our employees? I'd rather not tie customer billing to a person's login.**

It doesn't use a person's login. Linked billing, a beta on Claude Platform, lets customers pay for the Claude usage in your product through their own Claude organization. In this setup your back end calls the Claude API as a service account, which is a non-human account inside your Claude organization.

One service account has a special role. When you configure your OAuth app in the Claude Console, you pick it as the app's operator service account, and from then on it is the only account that can bill your linked customers. Other accounts in your organization can't bill them.